An online furniture store already submits its overnight product-description jobs in bulk. It also opens a shopper chat at 8 a.m., and the developer's idea is to slip one extra entry into the bulk job that loads the chat's long catalog prompt before opening.

On the Claude API, loading a prompt ahead of traffic is a cache pre-warm: a `max_tokens: 0` request that writes the prompt cache and bills zero output tokens. The bulk route won't accept it. `max_tokens: 0` inside a Message Batches request is an `invalid_request_error`.

The pre-warm belongs in a direct, non-streaming call, such as `client.messages.create` in Python, with `cache_control` on the system prompt that the chat shares. Timing matters too. The default cache needs re-warming at least every 5 minutes, so the store should fire the call just before the chat opens.